**What files should I gather before asking Cowork for an ad recap, and where do the results end up?**

Gather three kinds of files: the platform exports, the campaign brief, and last period's recap deck. Drag them into one folder on your machine and point Claude Cowork at it. That folder becomes the working folder, meaning Cowork both reads from it and writes to it. A folder such as `Campaigns / Spring-Launch / performance` might hold `google-ads-export.csv`, `meta-ads-export.csv`, `ga4-conversions.csv` and `recap-deck-wk16.pptx`. When the task runs, Cowork writes the analysis, the new recap deck and the link to the shared artifact back into the same folder, alongside the files you started with.